If cloudflared crashes or its host reboots while still holding an invalidated token, that host cannot reconnect. For Claude Platform MCP tunnels (research preview) on Docker Compose, the exposure lasts until the host has the new `TUNNEL_TOKEN` and you have run `docker compose up -d cloudflared`, so work through every machine without delay. The window starts immediately, at the instant someone clicks **Rotate token** in the Claude Console.